Unified Claude, which combines chat and Cowork for Claude Enterprise, runs tasks in the cloud. A user can therefore begin a task on desktop and pick it up on web or mobile. Files on the user's own computer remain reachable too, through the Claude desktop app. Each of these two abilities, moving across devices and working with local files, is available only if the organization allows it.